**How does the litigation-legal plugin build a timeline for a case?**

Through its **chronology** skill. Anthropic's Litigation Counsel Plugin, part of the claude-for-legal repository, uses this skill to extract dated events from the document sources declared for a matter and from files you upload. It de-duplicates those events, then tags each one's significance according to the matter theory, which is recorded in the matter's `matter.md` file. You can build a new chronology or update an existing one with:

```
/litigation-legal:chronology [slug]
```

The result lives in the matter's folder as `chronology.md`, an advocacy-facing timeline created on demand. A significance tag is a judgment call, the kind that the plugin marks `[SME VERIFY: specific judgment call]` for review by a licensed attorney.